To keep tool access controlled even if an agent or its environment is compromised, Anthropic's Zero Trust for AI Agents guide advises enforcement outside the agent itself. Static API keys do not qualify for this job; in the guide's words they "are not acceptable for tool authentication, even at Foundation." What does qualify is a short-lived token tied to the calling agent's identity, or certificates on an API interface. Requiring authentication for tools in either way is, per the guide, the easiest route to that outside control.